**Checking for an MCP App UI before invoking a tool**

A CI pipeline may need to know in advance whether a Model Context Protocol tool comes with a user interface (an MCP App) and so requires a browser. The MCP Inspector CLI answers that without running the tool. It prints a single JSON line with fields such as `hasApp`, `toolName`, `resourceUri` (the `ui://` resource), `csp` and `permissions`. The probe is requested by adding `--app-info` to a `tools/call` command:

```bash
mcp-inspector --cli node build/index.js --method tools/call --tool-name my_tool --app-info
```